**Just curious before I run it: what do the agents actually do in the fixed-team example of the Claude Cookbook's async multi-agent orchestration recipe?**

They say hello to each other. The fixed N-agent team example, written with the Anthropic Python SDK, has three agents, one lead and two helpers, each with a one-line persona. All three use this system prompt template, filled in with their own name and their peers' names:

```python
TEAM_SYSTEM = "You are {name}, one of 3 agents working together (peers: {peers})."
```

The agents introduce themselves through the `send_message` tool, which delivers text to other agents. The lead then writes a one-sentence summary of the team and ends the run. There is no domain tool involved, so what you watch is purely the messaging path.